**Message style missing in the Code tab: check for a rejected call**

A Claude Code mod's bubbles or fonts may not appear in the Claude Desktop app's Code tab because the call that sets them was refused. Writing the error into the transcript reveals which fix applies:

```javascript
try {
  await $.theme.set({ style })
} catch (error) {
  $.ui.log(error.message)
}
```

If the message points at one property, for example `style.Text.fontSize is a number of points, 11 to 28`, give that property a different value. If it includes `theme.set does not know the attribute "style"`, the app showing it needs a newer Claude Code, since versions before v2.1.329 refuse `style` in `$.theme.set`.